"If the sandbox can only reach the hosts I list, does that also limit what the agent looks up online?" asks an operations lead who is evaluating the NVIDIA OpenShell quickstart for Claude Managed Agents in `anthropics/claude-quickstarts`.

It does not. `policy.yaml`, the file of rules that OpenShell enforces, covers the self-hosted sandbox on her machine and nothing beyond it. Three kinds of tool run on Anthropic's side instead: `web_fetch`, `web_search` and MCP servers. Their traffic never passes through the sandbox, so no rule in `policy.yaml` governs them.

For that reason the quickstart's agent file, `agents/openshell-demo.md`, turns the two web tools off. When she adapts the quickstart for her own agent, she should count `web_fetch`, `web_search` and any MCP server as outside the OpenShell policy.